**Q: Filter spend limit increase requests by person, Claude API. Email or ID?**

ID. The endpoint `GET /v1/organizations/spend_limit_increase_requests` has an optional query parameter named `actor_ids[]` that narrows the list by requester. It is an array of strings, and each string is a tagged user ID that starts with `user_`, such as `user_01WxYzAbCdEfGhJkMnPqRsTu`. Because it is an array, it can hold more than one requester's ID.

```bash
curl -G https://api.anthropic.com/v1/organizations/spend_limit_increase_requests \
    --data-urlencode 'actor_ids[]=user_01WxYzAbCdEfGhJkMnPqRsTu' \
    -H 'anthropic-version: 2026-10-21' \
    -H "Authorization: Bearer $ANTHROPIC_API_KEY"
```

The example response shows an ID of this form in each request's `actor.user_id` field. Requests from people who are no longer members are excluded from this endpoint's results.